Claude's memory is stored as a set of individual topics that Claude saves while the user chats, rather than as summaries written after conversations end. Saving happens on its own, and a user can also tell Claude to "remember this" to save something directly. Whatever has been saved can be reviewed and edited at any time in Settings.